# How to fetch one local session from the Claude Compliance API

A local session in the Claude Compliance API is an object describing a session that ran in a product such as Cowork, Claude Code or Claude in Chrome. These steps retrieve a single one by its ID.

**1. Take the ID as it is.** Local session IDs carry the prefix `clls_` and are unique within the parent organization. Pass the value along unchanged and do not parse it, since the format may change without notice.

**2. Put the ID in the path.** The endpoint is `GET /v1/compliance/apps/sessions/local/{local_session_id}`, where `local_session_id` is a string path parameter.

**3. Set the headers.** The endpoint takes an `anthropic-version` header and an optional `x-api-key` header. This request authenticates with a Bearer token:

```bash
curl https://api.anthropic.com/v1/compliance/apps/sessions/local/$LOCAL_SESSION_ID \
    -H 'anthropic-version: 2026-10-21' \
    -H "Authorization: Bearer $ANTHROPIC_COMPLIANCE_API_KEY"
```

**4. Read the response.** A successful call returns an object whose `type` is `"compliance_local_session"`. Its other fields are `id`, `created_at`, `updated_at`, `organization_uuid`, `product_surface`, `tags`, `truncated`, `user` and `workspace_id`.

**5. Reuse your list parser.** The retrieve endpoint returns the same session object as the Compliance API's endpoint for listing local sessions, and it resolves `user.email_address` in the same way. Code that already handles a session from a list response can handle this one too.